Not sure whether a project is ready to call Claude Models on Google Cloud (Anthropic managed)? List its enabled services and search the output for `claude.googleapis.com` and `anthropic-managed-claude.cloudpartnerservices.goog`:

```bash
gcloud services list --enabled --project=my-project-id
```

If either is missing, enable it under **APIs & Services**, or turn on both from the CLI. It's a one-time step per project, and `my-project-id` stands for your real project ID. The command for both is `gcloud services enable`:

```bash
gcloud services enable claude.googleapis.com \
  anthropic-managed-claude.cloudpartnerservices.goog \
  --project=my-project-id
```